**Team totals that exceed the company total**

A controller at a manufacturing firm, Oleg, adds up Claude costs team by team and lands above the company-wide figure. Some engineers belong to both a design team and a quality team, and that explains the gap.

When the legacy Claude Enterprise report `GET /v1/organizations/analytics/user_cost_report` is grouped with `group_by[]=rbac_group_id`, it uses any-membership semantics. A user in several RBAC groups (teams) contributes their full usage to each group's row. The named-group rows overlap, and their sum can exceed the organization total. For the true total, Oleg runs the same query without `group_by[]`.

A null `rbac_group_id` marks the single unassigned row, which holds users who were in no group on that UTC day. The endpoint needs an API key with the `read:analytics` scope, and new integrations should use `GET /v1/organizations/analytics/cost` in the Usage and Cost Analytics API.